A team grading thousands of test cases overnight has no need for instant replies and can cut its token bill in half. Submitting that work as an asynchronous batch costs 50 percent of what the same input and output tokens cost at standard Claude API prices. To estimate the spend, count tokens in millions and multiply by the model's batch rate, which is quoted in MTok (million tokens): $5 / MTok equals $5 per million. The feature that offers this pricing is the Message Batches API.